The policy-starter skill in Anthropic's ai-governance-legal plugin states why it exists. By its account, a lot of firms and in-house teams don't have a written AI usage policy yet. Others run on a 2024-vintage policy that doesn't mention the state AI laws, the EU AI Act implementing acts, the 2025 COPPA amendments, or what the team actually ended up doing with Copilot and Claude for Work. The skill, in the claude-for-legal repository, produces a draft policy for such teams.